**There's a long scheduled session in flight that is burning more than I'd like. If I cut the deployment's budget, will that rein it in?**

Not that session. In Claude Managed Agents (beta), a scheduled deployment copies its `budget` cap onto a session at the moment the session starts. Updating the deployment's budget afterward affects only runs that begin later, so the session in flight keeps the cap it was given.

To adjust spending on the running session, change the cap through the session itself. If you also want future runs to be cheaper, update the deployment as well; these are two separate changes. Amounts are in cents, so going from `"2000"` to `"500"` takes the per-run cap from $20 to $5.